**Why an MCP client may refuse a server's metadata document**

A mismatch between the URL a client connects to and the URL that the server declares as its identity makes the metadata unusable: RFC 9728 Section 3.3 forbids clients to use it. If clients reach an HTTP-based Model Context Protocol (MCP, version 2026-07-28) server at `https://your-server.com/mcp`, that exact string is the value to publish. It belongs in the `resource` field of the Protected Resource Metadata document, written as `"resource": "https://your-server.com/mcp"`.